**Scripting bundle setup for each new team**

Lucía, a platform administrator, automates onboarding in Ruby. Each time a team forms, she wants a script to set up its Claude Tag Bundle, give it a new name when the team reorganizes, and attach a code repository as read-only. Her project is pinned to an early December SDK, and she has to choose an upgrade target.

The Anthropic Ruby SDK gained these abilities in two steps. Version 2.21.0 (2026-12-14) added read-only repositories to Claude Tag Bundles. Version 2.25.0 (2026-12-22) added support for creating and renaming Claude Tag Bundles, plus support for Claude Tag Bundle credentials and domains.

Stopping at 2.21.0 would give Lucía the read-only repositories alone. Her full script, with creation and renaming, calls for 2.25.0, which also brings the credentials and domains support.